The internal ticketing tool at a game studio keeps one ticket for each item that Anthropic has flagged for review. Whenever a reviewer opens a ticket, the tool downloads the whole list and searches it for the matching ID.

That workaround is unnecessary, because the Safety Cases API can return a single Safety Case directly. A Safety Case is a case that Anthropic sends about flagged messages, and the API is a beta part of the Compliance API on Claude Platform. The tool sends `GET /v1/compliance/review/cases/{case_id}` with the stored `id` in the path, plus the `anthropic-version` header that every request needs:

```
GET /v1/compliance/review/cases/rvc_01Hq3Zt8KpWv5NcR2yLbXs7D
```

On the Claude API, a Console Admin API key created while the API is available to the organization can make this read. Listing remains the way to discover new Safety Cases.